**Reusing a response id that was already continued**

With message threads, a beta of the Claude Messages API (header `message-threads-2026-08-12`), each follow-up request names the prior response in `previous_message_id` and sends only new messages. Pointing at an `id` that has been used before gets a 400. Use the newest response's `id` when you have it. When you don't, for example because a continue stream dropped before `message_stop`, resend the entire conversation with `"thread": {"type": "create"}`. The API labels this failure with the `error_code` `thread_already_continued`.